Because the `design-space-explore` and `rfq-to-quote` skills of Claude for Manufacturing are built on Autodesk Fusion, one available vendor MCP adds no capability to the plugin today, a point its known-systems reference instructs Claude to state. A plant that wants it anyway opts in to Onshape Labs and clicks Subscribe on FeatureScript MCP Server in the Onshape App Store; no key is generated, as sign-in happens automatically. Whether subscribing is free remains unconfirmed. The server is Onshape's Labs app at `https://fs-mcp.labs.onshape.app/mcp`.